**Q: I'm wrapping the Go SDK's memory store calls in my own interface. Which return types do I need to declare?**

On the beta service `client.Beta.MemoryStores` in the Anthropic Go SDK, four methods share one result type: `New`, `Get`, `Update` and `Archive` all return `*anthropic.BetaManagedAgentsMemoryStore` along with an `error`. `List` wraps that type in a cursor page and returns `*pagination.PageCursor[anthropic.BetaManagedAgentsMemoryStore]`.

```go
var newParams anthropic.BetaMemoryStoreNewParams // fill in
store, err := client.Beta.MemoryStores.New(ctx, newParams)

var listParams anthropic.BetaMemoryStoreListParams
page, err := client.Beta.MemoryStores.List(ctx, listParams)
```

`New` and `List` take no ID argument, only the context and params. If your interface also covers `Delete`, declare `*anthropic.BetaManagedAgentsDeletedMemoryStore` for it.